# How to give a Sonnet agent an Opus advisor (Claude Managed Agents, Python)

An advisor is a more capable model that an agent's own model can consult mid-turn. These steps attach one using the Python SDK.

**1. Install a recent SDK.** The typed roster shape needs `anthropic>=0.121.0`.

```
pip install -qU "anthropic>=0.121.0"
```

**2. Pass the standard beta header.** The advisor entry works under `managed-agents-2026-04-01`, the standard Managed Agents beta header.

**3. Declare the advisor in the roster.** The roster is the `agents` list inside the `multiagent` block, where specialist agents are also listed. Add `{"type": "advisor", "model": ...}` to it. You do not write a tool definition for the advisor, and you do not create it as a separate agent.

```python
import anthropic

client = anthropic.Anthropic()

SYSTEM = """You are a backend engineer designing HTTP APIs.
Consult the advisor tool before any decision that would be
expensive to reverse. Do routine drafting yourself."""

designer = client.beta.agents.create(
    name="api_designer",
    model={"id": "claude-sonnet-5-5"},
    system=SYSTEM,
    tools=[{"type": "agent_toolset_20260401"}],
    multiagent={
        "type": "coordinator",
        "agents": [{"type": "advisor", "model": "claude-opus-5-5"}],
    },
    betas=["managed-agents-2026-04-01"],
)
```

Here `claude-sonnet-5-5` does the work and `claude-opus-5-5` gives the advice.

**4. Expect pairing problems at creation.** Two conditions apply to the model you name. It must be permitted as an advisor, and the platform must allow it to be paired with the agent's own model. If the pairing is ineligible, `agents.create` returns a 400 error, so you find out when saving the agent and not partway through a session.

**5. Confirm the roster.**

```python
print([entry.to_dict() for entry in designer.multiagent.agents])
```